Wanting Anthropic to encrypt certain stored Claude data with a key from one's own cloud is a choice that an organization is free to make or skip. For those that want it, the organization has to be eligible, and the request to enable the capability goes to its Anthropic account team. The optional capability being requested is customer-managed encryption keys, commonly shortened to CMEK.